The Claude Code extension for VS Code gained six typed commands in version 2.1.280. `/status` opens a Status dialog with the session's version, account, model and server details. `/sandbox` covers the sandbox mode, the unsandboxed fallback and excluded commands. `/chrome` opens the Claude in Chrome dialog. `/export` copies or saves the conversation as plain text. `/skills` opens the Slash commands dialog, which shows each skill's source, token estimate and on/off state. `/plan` switches to plan mode, sends a first planning prompt, or shows the session's plan.